For moving legacy code, two related resources serve different needs. A guided, command-driven path from discovery through plan, build and proof is what the Code Modernization plugin for Claude Code provides. Prompts, templates and scripts for large-scale language migrations come from a separate public kit, the GitHub repository anthropics/code-migration-kit-with-claude-code. A team may pick one of the two or use them both.